**What may follow a turn-scoped system message**

A turn-scoped system message (`clear_at: "next_user_message"`, Claude Messages API beta `mid-conversation-system-clear-at-2026-08-21`) obeys the placement rules for all system messages that carry content, both while it renders and after it clears. A `user` message immediately after it returns a 400 error, so an `assistant` turn has to sit in between:

```text
user, system (turn-scoped), assistant, user   -> valid
user, system (turn-scoped), user              -> 400
```

For tool loops, this means collecting every `tool_result` of a round in one user message and adding reminders after that message.